Two `ALTER DATABASE` statements carry out the rename in a self-hosted Claude Managed Agents restore, and both run from the `postgres` database. On Kubernetes, a database administrator runs them after everything is stopped, with `<database>` as the current database's name:

```sql
ALTER DATABASE <database> RENAME TO <database>_upgraded;
ALTER DATABASE <database>_restored RENAME TO <database>;
```

Docker Compose passes the same pair to `psql` in the `postgres` container:

```bash
docker compose exec -T postgres sh -c 'psql -U "$POSTGRES_USER" -d postgres \
    -c "ALTER DATABASE $POSTGRES_DB RENAME TO ${POSTGRES_DB}_upgraded" \
    -c "ALTER DATABASE ${POSTGRES_DB}_restored RENAME TO $POSTGRES_DB"'
```